Seeing the word "REDACTED" where a secret should be, a junior developer on an airport lost-and-found assistant concludes that the API key failed to load and a placeholder was sent in its place. The line came from this command:

```bash
ant --debug beta:agents list
```

```text
Authorization: Bearer <REDACTED>
```

That line is the normal debug output of the `ant` CLI for the Claude API. The `--debug` flag prints the HTTP request and response to stderr, and it redacts API keys in what it prints. The line still carries useful information: the CLI sends the API key in the `Authorization` header, as a bearer value. Only the key's characters are masked. Because of that masking, the trace shows how the credential travels but does not display which key it was. The command lists agents, a beta resource.